**Reading `stop_details.resumption` before acting on a refusal**

`stop_details.resumption` is the field that a Claude API client inspects when a request with Resumable Messages (beta, header `resumption-2026-10-08`) ends in a refusal. Its `type` takes one of two values:

| `type` | Meaning |
| --- | --- |
| `available_on_other_model` | Another model can take over the turn |
| `unavailable` | Another model can't take over the turn |

Whichever value appears, the client must not run any tool calls contained in the refused response.